`inference.thinking_binding` (`CMA_INFERENCE__THINKING_BINDING`) decides whether a self-hosted Claude Managed Agents server sends the `thinking.block_binding` field and the `thinking-binding-controls-2026-08-01` beta on model calls. It relates to earlier thinking, which the server can send back with each call so that the model keeps its reasoning. The setting applies to the `anthropic` and `bedrock` providers, and to `gateway` with `format: anthropic-messages`. Its default is `true`, except with `gateway`, where the default is `false`.